**Tracking many sessions and working until a condition is met**

Seeing which Claude Code sessions are still running, which are waiting on the user and which have finished became possible from one list in release 2.1.139. That list is agent view, introduced as a Research Preview and opened by running `claude agents`.

To have Claude continue over several turns until a stated completion condition holds, 2.1.139 also provided a slash command. While it runs, elapsed time, turn count and tokens update live in an overlay panel, and it is usable in interactive sessions, `-p` and Remote Control. The command is:

```
/goal
```